# Worked example: counting tunnel clients before an MCP tunnel certificate option change

To change the certificate option of an MCP tunnel in Claude Enterprise, you add a second install with the new option next to the running one. Both installs count toward the tunnel limits while they overlap, and either may receive any request. The number to watch is three: all installs together should total at most three tunnel clients, or one can be refused. A tunnel client is a pod or a host.

**Case A: one default Helm install.** A default install has two tunnel clients, which leaves room for one more. The second install therefore sets `gateway.replicaCount` to `1`, and the total is 2 + 1 = 3.

**Case B: three clients already running on Helm.** No room is left for the second install. Lower one install's `gateway.replicaCount` and apply that change first. Then pick a count for the second install that keeps the sum at three or fewer.

**Case C: a Docker Compose first host with two added hosts.** Remove one of the two added hosts before you add the second install. That host returns later. Once the second install has passed the setup page's tool call test, add it back with the second install as its first host.

**After the switch on Helm.** In case A the new install ends up with one replica, where the old one had two. When the first install has been removed, you can raise the second install's `gateway.replicaCount` to the value the first install used and apply the change. That last step is optional.